Claude Haiku 5.5, Claude Sonnet 5.5 and Claude Opus 5.5 were each trained on data up until June 2026. That month is their knowledge cutoff, the date at which a model's training data ends, and it is identical across all three. Any of these 5.5 models may not be aware of events or information from after June 2026 and may lack accurate information about them.